**Can I mix async tools with server tools and the MCP connector in one Messages API request?**

*My agent has a slow build tool that I want to run async. It also uses a server tool and the MCP connector. Do I need separate requests?*

One request can carry all of them. On the Claude Messages API, an async call is a custom tool call that your application answers first with a `tool_result` whose `status` is `"running"` and later with the real result. Your build tool can work that way next to server tools, the MCP connector, and programmatic tool calling.

The limit is that calls from those three features can't be async themselves. They also come with rules about what you send beside them, based on the response's `stop_reason` and on whether one of their calls is unfinished.